The consent template of the `/written-consent` skill, in the corporate-legal plugin of Anthropic's claude-for-legal repository, carries two standard "RESOLVED FURTHER" clauses. The first authorizes and directs the company's officers, and each of them, to take all actions and to execute and deliver all documents, instruments, certificates and agreements that they deem necessary or appropriate to carry out the resolutions. The second looks backward: it ratifies, confirms and approves in all respects any actions that an officer previously took in connection with those resolutions.